**Q: I sprinkled some `println!` calls into my Rust MCP server for debugging and now it's broken. It runs over stdio. What did I do?**

The `println!` calls are the cause. A STDIO-based Model Context Protocol (MCP) server in Rust must never call `println!()` or `print!()`, since both macros write to standard output. Anything written to stdout corrupts the JSON-RPC messages and breaks the server.

Take every `println!` and `print!` out of the server, and send diagnostics to stderr or to a file. `eprintln!` writes to stderr, and libraries such as `tracing` or `log` are the recommended route once configured to stay off stdout. The ban applies to STDIO-based servers; an HTTP-based MCP server can log to standard output, because that output doesn't interfere with HTTP responses.